**How to find Security posture reads among Compliance API activities**

Reading an organization's Security posture results through the Claude Compliance API leaves a trace, which is useful when checking that a scheduled job ran. The request looks like this:

```bash
curl --fail-with-body -sS \
  "https://api.anthropic.com/v1/compliance/organizations/91012d09-e48b-438e-a489-1bebfd8fa6f9/security_posture" \
  -H "x-api-key: $ANTHROPIC_COMPLIANCE_ACCESS_KEY" \
  -H "anthropic-version: 2026-10-21"
```

1. Look for activities named `compliance_api_accessed`. One is recorded per qualifying request, both for a key for the parent organization, which can name any linked organization, and for a key for a single organization on Claude Enterprise, which can name only that organization.

2. Know which requests qualify. The request must clear the key check, the scope check, and the version check, and it must carry no query parameter. The scope is `read:compliance_org_data` or `read:org_audit`, and the `anthropic-version` header is required.

3. Do not read an activity as proof that the job received data. Once a request meets those conditions, the activity is recorded whether the call goes on to succeed or to fail. Check the job's own log for the HTTP status.

4. Read `url` to learn which organization was queried. For the call above, it names `91012d09-e48b-438e-a489-1bebfd8fa6f9`.

5. Avoid filtering on `organization_uuid` when the job uses a parent organization key. That field is `null` for such requests, so a filter on the linked organization's UUID would miss them.